**`RefreshOnHoldError`**

In Anthropic's token refresh sample for Linked billing (Claude Platform OAuth, beta), `refresh_connection()` fails with this Python error when a refresh token must not be sent again, and on every later call for that customer:

```python
class RefreshOnHoldError(Exception):
    new_tokens: ConnectionTokens | None = None
```

C#, Java and PHP name it `RefreshOnHoldException`. The stored record, `ConnectionTokens`, keeps `on_hold` and `hold_reason` so you can tell why. If only the secret-store write fails, the sample retries the write without refreshing again, and `new_tokens` holds the tokens to store.